The Claude Code ROI guide by Kashyap Coimbatore Murali opens its case with a statistic from Anthropic's research on the impact of AI on software development (https://www.anthropic.com/research/impact-software-development). That research found that 79% of Claude Code conversations were automation tasks. The author reads the figure as evidence that teams are seeing real productivity gains that go far beyond simple code completion.